On release days, Dmitri typed git labels by hand for his Claude Code plugin `deploy-helper`. His history held `v1.3`, `release-1.4` and `1.4.0-final`, and he wanted one consistent format without having to remember it.

Claude Code has a command for this. Run in the shell from the plugin's directory, `claude plugin tag` creates a git tag in the form `{name}--v{version}`, with two hyphens before the `v`. For `deploy-helper` at version 1.4.0, the tag is `deploy-helper--v1.4.0`.

```bash
claude plugin tag
```

Adding the `--push` flag sends the tag to the `origin` remote as well:

```bash
claude plugin tag --push
```

These tags matter when other plugins declare a version range on Dmitri's plugin, because Claude Code resolves those ranges against tags.